**Picked my two winners from a Claude API latency eval. Am I finished, or is there more to run?**

Two stages remain. In a measured latency search, where many latency changes are weighed on an eval for one Claude API workload, you choose two results: the fastest eligible configuration costing no more per task than your current setup (the baseline), and the fastest within your cost limit.

First, take each kept change out once. That tells you its share, meaning what that change contributes to the result. Second, re-run the results in a fresh full pass, which is an interleaved run over the eval's tasks with the baseline included. The numbers from that fresh pass are the ones you report.